**Gating hard-to-reverse actions in a Claude agent**

An external API call is hard to undo, so an agent harness can hold it until the user confirms. Anthropic's April 2, 2026 article on agent harness design offers this as an example of a wider point: any action requiring a security boundary is a natural candidate for its own dedicated tool, which hands the harness typed arguments to act on. As a way to pick out those actions, the article says a good criterion is often reversibility.